**Decision guide: tool use, MCP or agents in "Claude with Amazon Bedrock"**

Three modules of the Claude Academy course "Claude with Amazon Bedrock" suit developers with neighboring questions. The topic of the question decides which one to open.

**Choose the tool use module when the question is about tools themselves.** Its lessons address tool functions, JSON Schema for tools, handling tool use responses, running tool functions, sending tool results and multi-turn conversations with tools. Later lessons take up adding multiple tools, batch tool use, structured data with tools, flexible tool extraction and the text editor tool.

**Choose the Model Context Protocol module when the question is about building with MCP.** MCP is the abbreviation for Model Context Protocol, an open standard. This module teaches MCP clients, project setup, defining tools with MCP, the server inspector and implementing a client. It also has lessons on defining resources, accessing resources, defining prompts and prompts in the client.

**Choose the Agents module when the question is about Claude Code or Computer Use.** Here the lessons are "Claude Code in action", "Enhancements with MCP servers", "Parallelizing Claude Code", "Automated debugging", "Computer Use", "How Computer Use works" and "Qualities of agents".

Some topics show up in more than one place. Tools appear in the tool use module and again in the lesson "Defining tools with MCP". MCP has its own module, yet "Enhancements with MCP servers" belongs to Agents. The text editor tool sits under tool use, while Computer Use sits under Agents.